The brief-section-drafter skill in Anthropic's claude-for-legal repository covers four parts of a brief, each with its own job and inputs.

| Part | What it does | Inputs needed |
|---|---|---|
| Statement of facts | Tells the story in the client's frame, cited to the record | Chronology, key documents, deposition cites |
| Standard of review | Sets the bar the court applies | Procedural posture |
| Argument | Makes the legal case | Issue, authorities, facts |
| Conclusion | Asks for relief | What the client wants |